**How do I resume after Claude ends its turn with calls outstanding?**

*There's no `wait` call in the response for me to answer. What do I attach the result to?*

Attach it to the original tool call. With async tools on the Claude Messages API, a call you answered with `status: "running"` can receive a late result, which is a later `tool_result` block with the same `tool_use_id`. After a response with `stop_reason` `end_turn`:

1. Wait in your application until one of the running calls has a result to send. No wait call exists in this case, so there is none to answer.
2. Send a `user` message containing the late results.

Claude may respond by calling tools or by ending its turn again, so handle both and continue while any call is running.